# Questions and Answers About Claude for Nonprofits

**Which kinds of organizations can get nonprofit pricing?**
Anthropic opens the pricing in its Claude for Nonprofits program to registered 501(c)(3) organizations and to their international equivalents.

**Do schools qualify?**
Yes, at the K-12 level. Public and private K-12 schools are both eligible.

**Can Claude help with hiring and staff matters?**
The Claude for Nonprofits plugin, a set of skills and integrations pre-installed for every verified nonprofit, has an area called "your team". Its skills address job posts and interview guides, the onboarding of new hires, and answers about HR policy.

**Is board work included?**
Board recruitment is part of the same "your team" area of the plugin.

**What does the plugin offer a fundraising team?**
Fundraising is an area of its own. The skills there cover research on funders and grants, the writing of proposals, grant reporting, and relations with donors and funders.

**Do staff need a technical background to learn it?**
No technical background is required for the courses and tutorials that Anthropic makes available to nonprofits. They are intended to help a team feel confident using AI.

**What does the training cost?**
The courses and tutorials for nonprofits are free of charge.